**Q: Claude Code just popped up a box suggesting I install a plugin after running a command. How can I tell what triggered it?**

That is the **Plugin recommendation** dialog, shown when a CLI that Claude ran emitted a `<claude-code-hint />` tag for an official-marketplace plugin. It lists the plugin, marketplace and description, and names the command behind the suggestion:

```text
The example-cli command suggests installing a plugin.

Plugin: example-cli
Marketplace: claude-plugins-official
Description: Official integration for example-cli deployments
```

The command name is the first word of the shell command Claude ran. It is there so you can spot a mismatch between the command and the plugin being suggested, so compare the two before you answer.